Free-text answers pour into a customer survey platform from anyone with the link. A tool returns them word for word, and Claude's script tallies themes across thousands of responses.

That script is programmatic tool calling: Claude calls your user-defined tools from code in a code execution container, which on the Claude API requires tool version `code_execution_20260120` or later and a supporting model such as `claude-opus-4-6`. Results come back to the code as strings, and a string can hold any content. A respondent could type a code snippet or an executable command into the comment box, and the execution environment might process it.

Validate results before use whenever a tool returns data from external sources or accepts user input. If the output is interpreted or run as code, there is a code injection risk, so the survey backend should check the answers before placing them in a `tool_result`.